Priya supervised a systems analyst at a state transportation agency who has moved to a private firm. The analyst was an Owner in the agency's Claude for government organization and could have seen its admin API keys. Priya has already shut off his account in the organization admin portal and assumes the offboarding is finished.

It is not finished yet. Selecting **Deactivate** on the **Users** page signs the account out everywhere, refuses sign-in, and releases the seat, but it does not revoke admin API keys. Any admin API key that the analyst could have seen continues to work until an administrator revokes it.

Priya's offboarding checklist therefore needs a separate line: work out which admin API keys the departing person could have seen, and revoke each of them in addition to deactivating the account.